A CTO wants agents that run long jobs for many departments, but his team has no capacity to build the underlying systems that would host them. Rakuten's Yusuke Kaji, General Manager of AI for Business, described how Claude Managed Agents addressed this, in Anthropic's case study on Rakuten. The agents manage long-running tasks across engineering, product, sales, marketing and finance, and generate apps, proposal decks and spreadsheets in sandboxed environments. "As agents become more capable, Managed Agents lets us scale safely without building agentic infrastructure ourselves," Kaji said, adding that this lets Rakuten focus on democratizing innovation. He also said power users become "like Galileo," contributing across domains far beyond a single specialty or discipline.